**Decision guide: which form of the Update External Key call fits your platform?**

Update External Key partially updates an organization's CMEK (customer-managed encryption key) config. It is a `POST` to `/v1/organizations/external_keys/{external_key_id}`, and fields omitted from the body stay unchanged. The host and the credentials depend on the platform. Each curl command here sends an empty body (`-d '{}'`), which is where the fields to change belong.

**You call the Claude API directly.** Use `api.anthropic.com` with the API key as a bearer token.

```bash
curl https://api.anthropic.com/v1/organizations/external_keys/$EXTERNAL_KEY_ID \
    -H 'Content-Type: application/json' \
    -H 'anthropic-version: 2026-10-21' \
    -H "Authorization: Bearer $ANTHROPIC_API_KEY" \
    -d '{}'
```

**You use Claude Platform on AWS.** The host includes the region, the request is signed with `--aws-sigv4` and AWS credentials, and two extra headers carry the session token and the workspace ID.

```bash
curl https://aws-external-anthropic.$AWS_REGION.api.aws/v1/organizations/external_keys/$EXTERNAL_KEY_ID \
    -H 'Content-Type: application/json' \
    -H 'anthropic-version: 2026-10-21' \
    --aws-sigv4 "aws:amz:$AWS_REGION:aws-external-anthropic" \
    --user "$AWS_ACCESS_KEY_ID:$AWS_SECRET_ACCESS_KEY" \
    -H "x-amz-security-token: $AWS_SESSION_TOKEN" \
    -H "anthropic-workspace-id: $ANTHROPIC_AWS_WORKSPACE_ID" \
    -d '{}'
```

**You use Google Cloud (Anthropic managed).** The host is `claude.googleapis.com`, the project appears in the URL ahead of the endpoint path, and `gcloud` supplies the bearer token.

```bash
curl https://claude.googleapis.com/v1/projects/$ANTHROPIC_GOOGLE_CLOUD_PROJECT/locations/global/claudeOrganization/invoke/v1/organizations/external_keys/$EXTERNAL_KEY_ID \
    -H 'Content-Type: application/json' \
    -H 'anthropic-version: 2026-10-21' \
    -H "Authorization: Bearer $(gcloud auth application-default print-access-token)" \
    -d '{}'
```

All three commands share the headers `Content-Type: application/json` and `anthropic-version: 2026-10-21`, and all three end the URL with the ID of the External Key.